**Briefing: Legal Intake and Reporting with SpotDraft in Claude**

*What it is.* The Claude marketplace carries a SpotDraft plugin that ties Claude to a team's SpotDraft workspace. With it, users search, review and manage their contracts inside Claude.

*Who it is for.* The marketplace listing describes the plugin as "Built for legal, sales, and ops teams who live in SpotDraft daily and want contract context without leaving their workflow."

*Legal intake.* Beyond contracts themselves, Claude can query legal intake requests and tasks held in SpotDraft. Four of the plugin's tools carry legal intake in their names. Two of them begin with `get_`: `get_legal_intakes` and `get_legal_intake_by_id`. The remaining two are `create_legal_intake` and `delete_legal_intake`.

*Reporting.* The listing also says that Claude can run analytics queries against the user's contract data for reporting purposes.

*How a team might use it.* A member of a legal team who spends each day in SpotDraft could ask Claude about the team's intake requests and tasks. An ops colleague preparing a report could have Claude run an analytics query over the contract data. In each case the work takes place inside Claude, against the SpotDraft workspace that the plugin has been connected to.